A JSON object with `"type": "rbac_group"` and an `id` like `rbac_group_012rppKaSVsmTo6NqRDXQXNF` is how the Claude API's sample output represents a role-based access control group. The same object has a `name` (`"Engineering"`), a `role_ids` array, a `source_type` (`"direct"`), and two timestamps, `created_at` and `updated_at`, written like `2024-10-30T23:58:27.427722Z`. This object sits inside `data` in the example 200 response of List RBAC Groups, `GET /v1/organizations/rbac_groups`, a beta organization endpoint that only Claude Enterprise organizations can call.